The Protocol Completion Menu is the screen that the clinical-trial-protocol-skill (anthropics/life-sciences) shows once Step 4 completes successfully. The workflow pauses there, and the skill tells Claude to display the exact menu, to avoid improvising or creating alternative options, and to wait for the user's selection before proceeding. The menu reports the study design, sample size, primary endpoint and study duration taken from the metadata, and it names the draft file `waypoints/02_protocol_draft.md` along with its size in KB.